# Design note: showing authorship in a local session transcript viewer

**Context.** The viewer displays transcripts that a Claude Enterprise organization pulls from the Compliance API's local session messages endpoint, which covers sessions on users' machines. An `assistant` role alone does not establish that Claude wrote a message, so display rules key on `provenance`, the field describing how each message was captured.

**Rules.**

- `provenance: null` is the common case and denotes verified content captured by the Claude API. Render it normally.
- Type `client_asserted` identifies an assistant message that the client sent as conversation history and that matched no captured response. Label its authorship as unverified.
- Type `synthetic_marker` identifies a record the endpoint created, such as `[system prompt content not shown]`. Render it as an annotation.
- Type `content_unavailable` gets a visible placeholder row.
- An unfamiliar type or reason also gets a row, and the viewer keeps going.

No record is hidden, because these messages are unavailable or unverified and still part of the session. Client-asserted and marker messages open with a bracketed explanatory `text` block that has `truncated: true`.

**Model label.** The `model` field names the serving model on captured assistant turns. It is `null` for user messages and whenever `provenance` is set. Markers and client-asserted history were not produced by a model, and for unavailable content the serving model is unknown. The viewer therefore leaves the label blank and never copies it from a neighboring turn.

**History rewrites.** A client may rewrite its history mid-session, for instance after context compaction. The transcript places a marker there and resumes with whatever new content the client sent. An organization with a finite retention period may see less: if the new content contains assistant messages, it is withheld through the last of them, and a second marker says so. The user messages after that point remain, followed by the rest of the session.